A community finance advocate works with people who pay their bills but have little or no credit history, and she asks whether AI risk tools help or ignore them. Anthropic's case study of Inscribe says that the company's Claude-powered tools expand access to financial products for underserved populations by reducing reliance on traditional credit metrics. CTO Conor Burke described the aim: "We're working towards increased fairness in financial services, opening doors for thin-file, unbanked, and credit-invisible individuals who are creditworthy but often overlooked." Burke presents fairness as something Inscribe is working toward through its AI Risk Agents, which serve banks and fintechs.